The `k12-lesson-plan-creation` skill in anthropics/k12-teacher-skills grounds science lessons in standards by following "Step 2 — Ground in standards" in its SKILL.md. The step has two paths. If the Learning Commons Knowledge Graph is connected, Claude uses the Science section of `references/learning-commons-kg.md`. If it is not connected, Claude proceeds from best knowledge and adds the disclaimer footer to the plan.